# Worked example: a gateway, a custom model ID, and a $20 budget

A platform team hosts its own Claude Managed Agents server and already operates a model gateway, where it refers to a model by an ID of its own. It wants each session of a code-maintenance agent to have a $20 budget that includes running time.

**Is the gateway supported?** Yes. Choice of inference provider lets the server send model calls to the Claude API, a cloud provider, or the team's gateway. It is one of four optional features that the hosted service lacks, along with single sign-on, a secret manager for vault credentials, and agent tokens.

**What does the budget need?** The amount is in cents, so $20 is "2000". The server computes spending from its own prices, which default to Anthropic's list prices as of the installed release. This plan meets both conditions that require the team to set its own prices: it uses a custom model ID, and it counts running time.

**Can the agent keep its async tools?** On a self-hosted server, an agent with async tools calls each one directly instead of writing a script. That arrangement isn't for this team, because sessions behind a model gateway should be created without async tools. The same advice would hold for Amazon Bedrock in AWS GovCloud.

**What about the diagrams that users link?** A `url` source in a user message loads only when the server calls the Claude API with no gateway. Here the model would get nothing but the URL, so the client switches the diagrams to `base64` sources.

The final plan has three changes: custom prices, sessions without async tools, and encoded images.